`iss`, the value defined by RFC 9207, can appear in the redirect that follows an OAuth sign-in. It matters under split metadata, the method for an MCP tunnel in Claude Enterprise that edits OAuth documents and moves `issuer` to the tunnel hostname of the authorization server's route. Any `iss` in the redirect has to be an exact match for that new `issuer`. With `issuer` set to `https://auth.abc123.tunnel.anthropic.com`, the redirect must carry that same string, or Claude refuses the sign-in.